The customer-escalation skill in Anthropic's customer-support plugin (anthropics/knowledge-work-plugins repository) sets a follow-up cadence for each severity level once an issue has been escalated. Critical issues get internal follow-up every 2 hours and a customer update every 2-4 hours, or per the SLA (service level agreement). High issues get internal follow-up every 4 hours and a customer update every 4-8 hours. Medium issues get daily internal follow-up and a customer update every 1-2 business days.